**Troubleshooting: getting started with the Claude Agent SDK**

**Problem: there is no Agent SDK for my language.**
The Claude Agent SDK is programmable in Python and TypeScript. It packages Claude Code as a library, with the same tools, agent loop, and context management, for building production AI agents. A service written in another language, such as Go or Ruby, can still drive that agent loop. Launch the Claude Code CLI as a subprocess and give it both of these options:

```
-p
--output-format json
```

**Problem: I am writing an SDK program for a job I will run once.**
The SDK may be the wrong tool here. One-off tasks from a terminal, like interactive development in general, belong to the Claude Code CLI, which is the terminal interface designed for daily interactive use.

**Problem: I need to know what changed in the SDK.**
Each language keeps a changelog of updates, bug fixes, and new features in its own repository:

- TypeScript: https://github.com/anthropics/claude-agent-sdk-typescript/blob/main/CHANGELOG.md
- Python: https://github.com/anthropics/claude-agent-sdk-python/blob/main/CHANGELOG.md

**Problem: I think I found a bug in the SDK.**
Report it as a GitHub issue in the repository that matches your language. TypeScript bugs go to https://github.com/anthropics/claude-agent-sdk-typescript/issues, and Python bugs go to https://github.com/anthropics/claude-agent-sdk-python/issues.